**Q: client-review skill in meeting-prep-agent: what are the steps, in order?**

The client-review skill in Anthropic's anthropics/financial-services repository, which prepares client review meetings, lays out a six-step workflow:

1. Client Context gathers facts about the client, household and accounts.
2. Portfolio Performance tabulates returns against benchmarks and attributes them.
3. Allocation Review compares current allocation with the target.
4. Talking Points produces a timed meeting agenda.
5. Proactive Recommendations lists suggestions based on the review, such as rebalancing trades.
6. Output assembles the deliverables, including a one-page client review summary.

A set of "Important Notes" on running and documenting the meeting follows the six steps.